An IT coordinator at a small design studio keeps a spreadsheet of every add-on her team installs, with a column for what each one contains. A colleague has asked to add a tool that frees up disk space in Cowork sessions, and she needs to fill in that column.

The tool is the Vm Disk Cleanup plugin on the Claude marketplace. Under "What's included," its listing shows a single item, a skill named `vm-cleanup`. That is the entry for her spreadsheet: one skill, `vm-cleanup`. For the purpose column, the listing says the plugin prevents and recovers from disk-full errors in Cowork session VMs and Claude Code environments, and that it clears caches, temp files, build artifacts and `node_modules` in a phased cleanup.